**Does Escape always close a Claude artifact? Sometimes it takes several presses, and on an older one it doesn't get me out.**

Escape works outward in steps. In Claude's artifact panel, it first dismisses an open menu or pop-up, then moves you out toward the panel. Only when focus is on the panel itself does Escape close it; on a header button, it acts on that button. Your older artifact may be a legacy one, recognizable by controls at the top of the panel for viewing the code, copying the content, or downloading it. Legacy artifacts lack the Escape route out of their content. Also, an artifact opened on its own page from the Artifacts tab has no panel to close.